**What a computer and account need before Cowork will run**

Before handing work to Claude on a desktop, a person should check three things: that the machine runs macOS or Windows with the Claude desktop app installed, that the Claude subscription is a paid one, and that the internet connection will stay active for the whole session. These are the system requirements that Anthropic's product guide gives for Claude Cowork, which runs inside the desktop app.